**Troubleshooting: `helm install` of `cma-sandboxes` fails on the values file**

**Situation.** You are installing Anthropic's chart for per-session Claude Managed Agents (beta) sandboxes, and this command fails:

```bash
helm install cma \
  oci://us-docker.pkg.dev/anthropic-public-registry/sandboxes/charts/cma-sandboxes \
  --version 0.1.2 --namespace cma -f cma-values.yaml --wait
```

Your `cma-values.yaml` contains one line:

```yaml
platform: gke
```

**Cause.** Three settings are mandatory, and two are absent: `egress.clusterCIDRs` and `egress.cmaServer.public`.

**Fix.**

```yaml
platform: gke
egress:
  clusterCIDRs:
    - 203.0.113.10/32
  cmaServer:
    public: true
```

Replace the sample address with your cluster's Kubernetes API endpoint, and add any other address of yours that sandboxes must not reach. The private ranges don't need listing, because the chart blocks them already. `public: true` reflects the Claude API's public address. In some cases `egress.clusterIsPrivate: true` is used in place of `egress.clusterCIDRs`; the chart's install guide in the `anthropics/anthropic-cli` GitHub repository says which. `platform` also accepts `eks`, and `generic` for any other cluster.

**Before you retry on GKE.** Check whether the file also needs a top-level `gke` DNS setting. On a Standard cluster, the Google Cloud console shows the provider in the **DNS provider** field of the cluster's page. If the provider is kube-dns, run `kubectl -n kube-system get pods` and look for `node-local-dns` pods, which indicate NodeLocal DNSCache. Both Cloud DNS and kube-dns with the cache require the setting.

**After it succeeds.** Run the preflight check described in the install guide.